Marketing work that runs from making the content to publishing it and measuring the response can be handled from Claude through one connector. It automates the creation of videos, PDFs and images from templates, it posts to social platforms, and it is meant for tracking engagement and growing it. That connector is Orshot, which appears in the Claude marketplace with an "Add to Claude" button.